**Briefing: Word (By Anthropic)**

Word (By Anthropic) is an extension listed in the Claude plugin marketplace on claude.com. Its one-line summary reads "Control Microsoft Word with AppleScript automation," and the listing carries an "Add to Claude" link.

*What it does.* The extension allows Claude to interact with Microsoft Word on macOS. The listing groups this work under four headings: document creation, editing, formatting and management. The platform named is macOS, which follows from the way the extension works.

*How it reaches Word.* Control happens through macOS AppleScript automation. AppleScript is the macOS mechanism the extension uses to direct the Word application. Access is not automatic. Before the extension touches Microsoft Word, it requires the user's explicit permission, and that permission is given through macOS security prompts. The operating system asks, and the user decides whether the extension may proceed.

*Relationship to Microsoft.* Although the extension operates a Microsoft application and has "Word" in its name, the listing states plainly: "It is not affiliated with or endorsed by Microsoft Corporation." The parenthetical "By Anthropic" in the title identifies whose extension it is.

*Summary for a reader deciding whether it applies.* A person who uses Microsoft Word on macOS and wants Claude to create, edit, format or manage documents in it is the intended user. That person should expect to approve macOS security prompts first, and should understand that Microsoft Corporation has neither endorsed the extension nor any affiliation with it.